**If I push Claude Code settings from the admin console, engineers have no way around them, correct?**

Not quite. Managed settings delivered from the admin console are a client-side control, with these gaps:

- An engineer can get around them on a device the organization doesn't manage.
- They are bypassed when Claude Code is set to use a third-party provider such as Amazon Bedrock or Google Cloud's Agent Platform.
- Claude Code can apply its local cache of console settings at startup, so an engineer's edit to that cache can apply until the next successful fetch.

For stronger enforcement, deliver the settings file through MDM to enrolled devices. Check the console as well: by default, a single policy key set there makes Claude Code ignore the MDM copy, except for the keys read from every source.